**Where can I study MCP transports?**

*Question:* STDIO and StreamableHTTP in MCP. Any Claude Academy lessons on these?

*Answer:* Yes. Take the Claude Academy course "Model Context Protocol: Advanced Topics" and go to its second part, "Transports and communication". That part of the Model Context Protocol (MCP) course has five lessons, listed in this order:

- JSON message types
- The STDIO transport
- The StreamableHTTP transport
- StreamableHTTP in depth
- State and the StreamableHTTP transport

STDIO has one lesson of its own, while StreamableHTTP appears in three: the lesson on the transport, the in-depth lesson, and the lesson on state. The JSON message types lesson opens the part, ahead of both transports.